**I only ran a handful of tiny test calls on the Claude API last month, maybe a few cents' worth, and no invoice ever showed up. Is usage that small just free?**

It isn't waived, only carried forward. Claude API invoices below $0.50 aren't charged on their own, because $0.50 is the minimum amount Anthropic's billing system can charge. That explains why a small amount of usage may not produce an invoice. The amount rolls forward and shows up on your next invoice as an applied balance, a line for an existing account balance that was automatically applied to that invoice. Look for the "Applied balance" line when the next one arrives.